A developer of a language-tutoring app opens an old agent run in her terminal to ask a follow-up question. The transcript loads, but she cannot send anything, and she suspects that her install is broken.

She used `ant beta:sessions connect <session-id>`, the `ant` CLI command that attaches a terminal to an existing Managed Agents session. Ordinarily it loads the transcript, follows it live, and lets her send a message, interrupt the agent, or answer a tool call that awaits approval. The command is read-only, however, when the session is `terminated` or archived. If her session is in one of those states, the behavior is expected.

She can still use the connection to read what happened. To give the tutoring agent new work, she can start a fresh session with `ant beta:sessions create`, passing `--agent` and `--environment-id`, and connect to the new ID.